**Is a 30,000-token compaction trigger allowed in the Claude API?**

No. A threshold of 30,000 falls below the minimum, because server-side compaction needs a trigger of at least 50,000 tokens; 50,000, 80,000 and 100,000 all qualify. The limit matters when porting a small threshold from a removed client-side tool runner option. Custom `instructions` and `pause_after_compaction` are among the other settings the feature accepts. All of this concerns the `compact_20260112` edit in `context_management`, which is in beta and requires `compact-2026-01-12` to be enabled.